Users on Bedrock, Vertex, or Foundry, and those with telemetry off, saw two changes in Claude Code 2.1.251. A direct call to the GitHub API, made via `gh auth token`, `GH_TOKEN`, or `GITHUB_TOKEN`, took the place of `gh pr view` for the footer PR badge. Those users, along with users of Claude Platform on AWS, also gained access to the `/radio` command.